**Per-user Claude usage next to an endpoint view of agents**

Knowing which user did what in Claude, Claude Code, and Cowork is more useful when it appears beside what is seen on endpoints: AI agents, Model Context Protocol (MCP) servers, and extensions. Neo Security's console combines the two. The Claude side is fed by audit log events and conversation content from Claude Enterprise, retrieved through the Claude Compliance API after the organization's Primary Owner has enabled it.